If the live preview of a reply freezes after its first few sentences in Claude Managed Agents (beta), those sentences are an unbroken run from the start of the text, with no gap in the middle. The preview will not resume for that event, though the full reply still comes in the buffered `agent.message`. This pattern, a contiguous prefix followed by silence, is how the server's shedding of event deltas under load appears to a client.